A session with no `/workspace` volume on a self-hosted Claude Managed Agents server has files that last exactly as long as its sandbox. When the sandbox ends, those files end with it. This matters when pausing an agent, since a pause ends the sandboxes of the agent's sessions, including idle ones. Unpausing afterward doesn't restore their processes, their logs, or any files that were outside a `/workspace` volume.